**Comparison: runbook tools and automation tools in the Risotto plugin for Claude**

According to its Claude marketplace listing, the Risotto plugin lets users "run runbooks and automation tools directly from your AI workflow," alongside browsing tickets, searching their knowledge base and looking up users. Runbooks and automation tools are mentioned together in that sentence, but the plugin serves them with separate sets of tools that differ in size and in kind.

| | Automation tools | Runbooks |
|---|---|---|
| Number of plugin tools | Two | Eight |
| Listing and retrieval | `list_tools` | `list_runbooks`, `get_runbook` |
| Execution | `execute_tool` | none named for it |
| Creating and changing | none | `create_runbook`, `update_runbook`, `duplicate_runbook`, `delete_runbook` |
| History | none | `list_runbook_revisions`, `list_ticket_runbook_history` |

For Risotto's automation tools, the plugin offers a compact pair: `list_tools` to list them and `execute_tool` to run them.

Runbooks receive wider coverage. Going by the tool names, two of the eight read runbooks, four manage them (create, update, duplicate and delete), and two concern history. The history tools point at different things: `list_runbook_revisions` is named for a runbook's revisions, whereas `list_ticket_runbook_history` is the only runbook tool with "ticket" in its name, tying runbook history to tickets.

Together these ten tools make up a little under half of the 22 that the plugin lists.